Mei maintains an internal billing dashboard whose error handler logs only status codes. One morning the spend panel is blank, and the log says nothing more than "400".

The panel calls Get Cost By Dimension (`GET /v1/organizations/analytics/cost`), a beta endpoint of the Claude API. Its endpoint-specific error code is `cmek_key_disabled`, returned with HTTP status 400. The code arrives in the response body as the value of `error.details.error_code`, so Mei's handler has to read that field to see it.

The status alone does not identify this error. The endpoint can also return the Claude API's general HTTP errors, and it returns a 400 error to organizations with HIPAA readiness enabled, for which it is not available. Mei updates the handler to log the response body and to check whether `error.details.error_code` equals `cmek_key_disabled` before reporting the failure.